**Worked example: a `summarize` prompt for an MCP server**

A prompt in the Model Context Protocol (MCP) is a parameterized message template. The host application offers it as a slash command or menu item, the user picks it and fills in the arguments, and the generated messages enter the conversation. The `resources-and-prompts.md` reference of the `build-mcp-server` skill, part of the `mcp-server-dev` plugin in anthropics/claude-plugins-official, recommends prompts for canned workflows that users run repeatedly. Its examples are `/summarize-thread`, `/draft-reply` and `/explain-error`, and its verdict is "Near-zero code, high UX leverage."

The reference's TypeScript SDK example passes `server.registerPrompt` a name, an object with `title`, `description` and `argsSchema`, and a handler:

```typescript
server.registerPrompt(
  "summarize",
  {
    title: "Summarize document",
    description: "Generate a concise summary of the given text",
    argsSchema: { text: z.string(), max_words: z.string().optional() },
  },
  ({ text, max_words }) => ({
    messages: [{
      role: "user",
      content: { type: "text", text: `Summarize in ${max_words ?? "100"} words:\n\n${text}` },
    }],
  }),
);
```

The fastmcp version in Python is a function under `@mcp.prompt` that returns the message string:

```python
@mcp.prompt
def summarize(text: str, max_words: str = "100") -> str:
    """Generate a concise summary of the given text."""
    return f"Summarize in {max_words} words:\n\n{text}"
```

The code reflects the three constraints on prompts. First, `max_words` is a count, yet it is declared as a string with the fallback `"100"`, because prompt arguments cannot be numbers, booleans or objects. Any conversion belongs inside the handler. Second, the result is a `messages[]` array. This example holds one text message, but the array can also include embedded resources or images. Third, the handler has no side effects: it assembles a request for a summary and performs no action of its own.